A clinical trial protocol drafted in pieces has to be assembled into one document at the end. In Anthropic's anthropics/healthcare repository on GitHub, the healthcare plugin's clinical-trial-protocol skill writes its protocol sections to separate files during Steps 2, 3 and 4. One complete markdown protocol then comes from joining those files, and that job falls to the closing subskill, Step 5, "Concatenate Final Protocol", defined in `references/05-concatenate-protocol.md`.